A developer building a homework tutor in Java gets a mix of questions: some ask for a capital city, others need a multi-step algebra solution. She has written a keyword classifier that guesses how much reasoning each question deserves, and it guesses badly.

The Claude API can make that decision itself through adaptive thinking, a mode in which Claude decides dynamically when to think before answering and how much. It is the recommended thinking mode for Claude 4.6+ models, which covers Fable and Mythos 5, 5.1 and 5.2, Opus 4.6 and later, and Sonnet 4.6 and later. With the Claude Java SDK, she can drop the classifier and send the same configuration for every question:

```java
MessageCreateParams params = MessageCreateParams.builder()
    .model("claude-opus-5-6")
    .maxTokens(16000L)
    .thinking(ThinkingConfigAdaptive.builder().build())
    .addUserMessage("What is 27 * 453?")
    .build();
```